**Q: I flipped off Respond in channels, so DMs with Claude in Slack are blocked too, right?**

No. On the Team plan, **Respond in channels** only affects channels. Members who have linked a Claude account can keep sending Claude one-to-one direct messages in Slack while that switch is off.

Direct messages have their own control in Claude Tag admin settings:

1. Open `claude.ai/admin-settings/claude-tag`.
2. Find the **Direct messages** row and click **Edit**.
3. Turn off **Allow direct messages**.

That stops one-to-one direct messages from members with a connected Claude account. Members who haven't connected an account are a separate case, handled by a different procedure for stopping direct messages from members without a Claude account.